**A conversation about giving a Claude Opus 4.6 agent write access**

Two engineers are preparing an agent on Claude Opus 4.6 that will refactor a shared repository.

*Mara:* It has a shell and our team chat tool. Can we just describe the refactor and let it go?

*Devin:* I wouldn't. With no guidance in the prompt, Opus 4.6 might do things that touch shared systems or are difficult to reverse. Deleting files, force-pushing and posting to external services are the typical cases. If we want it to check with us first, the prompt has to say so.

*Mara:* I don't want a question before every edit.

*Devin:* You won't need one. Anthropic's sample prompt asks Claude to consider how reversible an action is and how much impact it could have. Editing files and running tests are local and reversible, so the prompt encourages them. Asking the user is reserved for what is destructive, hard to reverse or affects shared systems.

*Mara:* How does it know where the line falls?

*Devin:* The prompt gives examples in three groups:

```text
- Destructive operations: deleting files or branches, dropping database tables, rm -rf
- Hard to reverse operations: git push --force, git reset --hard, amending published commits
- Operations visible to others: pushing code, commenting on PRs/issues, sending
messages, modifying shared infrastructure
```

*Mara:* So an ordinary push counts too, with no force flag?

*Devin:* Yes. Pushing code is in the third group because other people see it. A comment on a pull request and a chat message belong there for the same reason, though neither destroys anything.

*Mara:* And `git reset --hard` on its own checkout?

*Devin:* That is listed as hard to reverse, so the prompt has Claude ask before running it.